**`user.message` in Claude Managed Agents**

The `user.message` event starts a Claude Managed Agents session's work or continues it. Managed Agents is in beta (beta header `managed-agents-2026-04-01`), so the Python SDK call lives under `client.beta.sessions.events`. The call takes the session ID and an `events` list, and the message carries a `content` list of blocks such as text. Here `client` is the SDK client and `session` is an existing session:

```python
client.beta.sessions.events.send(
    session.id,
    events=[
        {
            "type": "user.message",
            "content": [
                {
                    "type": "text",
                    "text": "Analyze the performance of the sort function in utils.py",
                },
            ],
        },
    ],
)
```